A charting package, React or another JavaScript library used by an artifact in claude.ai or the Claude Desktop app can come from only a fixed set of third-party hosts, and any external host outside that set is not a permitted source. The set has six members: `unpkg.com`, `cdn.plot.ly`, `code.jquery.com`, `cdn.tailwindcss.com`, `cdn.jsdelivr.net` and `cdnjs.cloudflare.com`. Blocking them breaks the library-dependent parts of an artifact.